# Questions and answers: releasing an MCP server on the MCP Registry

**Which command puts a Model Context Protocol (MCP) server on the MCP Registry?**
`mcp-publisher publish`, from the official `mcp-publisher` CLI. It is the last step and relies on two earlier ones: writing the `server.json` metadata file and authenticating. A sequence with GitHub-based authentication is:

```bash
mcp-publisher init
mcp-publisher login github
mcp-publisher publish
```

`init` produces a template with some information derived from the project, which you edit before publishing.

**Is the Registry generally available?**
No. It is currently in preview, and breaking changes or data resets may occur before general availability.

**Must every release be published manually from a terminal?**
No. GitHub Actions can automate publishing to the MCP Registry.

**Is GitHub the only way to authenticate?**
It isn't. The Registry supports multiple methods. DNS authentication is one of them, and it lets a custom domain serve as the prefix of the server name.

**Why would a logged-in publisher see "You do not have permission to publish this server"?**
Being logged in is not enough when the method used doesn't match the namespace format of the server's name. A GitHub login goes with names that start with `io.github.your-username/`.

**What does a successful run look like?**
The tool announces that it is publishing to `https://registry.modelcontextprotocol.io`, prints "✓ Successfully published", and follows with the server's name and version, for example "✓ Server io.github.my-username/weather version 1.0.1".